**An API key overriding your Claude subscription**

An approved `ANTHROPIC_API_KEY` environment variable sends Claude Code's requests through that key, bypassing your subscription. The `API key` row in `/status` is the place to check for it. To switch back, unset the variable in the shell you're using, delete it from your shell profile, and start `claude` again, then use `/login` if you have not yet signed in with the subscription. Pro, Max, Ultra, Team, and Enterprise subscribers should try this when Claude Code reports `Credit balance is too low`.